**A plugin without a manifest**

A folder that holds only component directories, such as `skills/` and `agents/`, can work as a Claude Code plugin and be loaded through the Claude Agent SDK. Claude Code finds the components on its own by looking at how the directory is laid out, a behavior called auto-discovery. Plugin directories usually do carry a manifest, but leaving it out is allowed. The optional file in question is `plugin.json`, stored at `.claude-plugin/plugin.json` under the plugin root.